Placement of `tool_addition` and `tool_removal` blocks on the Claude API follows one rule: the `role: "system"` message that carries them has to come after a user message, for example the `tool_result` turn. These blocks announce that a tool has arrived or been withdrawn mid-conversation and need beta `mid-conversation-tool-changes-2026-07-01`. Directly after a paused assistant turn that ends in a server-tool result, a system message containing only text is accepted, but a tool change returns a 400. The application resumes the paused turn first and sends the tool change afterward.